**Session operations in Claude Managed Agents**

Session operations are the Claude Managed Agents calls that act on a session after it has been created. There are five of them: retrieve, list, update, archive, and delete. Creating a session and sending it work are separate steps that come first. The operations are in beta and use the beta header `managed-agents-2026-04-01`. That beta status holds on all four supported platforms: the Claude API, Amazon Bedrock, Claude Platform on AWS, and Claude Models on Google Cloud (Anthropic managed).